**We route between Opus, Sonnet and Haiku. I assumed SDK middleware only covered the newest version of each. Correct?**

Coverage reaches further back than that. Anthropic SDK middleware, which intercepts and modifies the SDK's requests and responses, supports several versions in each of the three families.

- Opus has seven: `claude-opus-5-6`, `claude-opus-5-5`, `claude-opus-5`, `claude-opus-4-8`, `claude-opus-4-7`, `claude-opus-4-6` and `claude-opus-4-5-20251101`.
- Sonnet has four: `claude-sonnet-5-6`, `claude-sonnet-5-5`, `claude-sonnet-5` and `claude-sonnet-4-6`.
- Haiku has two: `claude-haiku-5-5` and `claude-haiku-4-5-20251001`.

Check your routing table against these exact strings. Two of the IDs end in a date suffix, namely `claude-opus-4-5-20251101` and `claude-haiku-4-5-20251001`, while the other eleven have none.